Anyone who wants to see an example of how a prior authorization approval letter can be laid out has a sample to consult. The place to look is `prior-auth-review-skill/assets/`, where the sample format is stored as a PDF named `Medicare_PA_Approval_Letter.pdf`. The template guide for the Prior Authorization Review skill in anthropics/healthcare points readers to this file.